Sales manager Ravi tells his company's Slack administrator that Claude should speak up at different moments in his team's busy channel. The administrator, Elin, manages channels from a script and wants to change this for that one channel.

In the Claude Tag API (beta, for Claude Enterprise organizations), the channel setting `reply_mode` controls when Claude replies. Its four values are `{"type": "automatic"}`, `{"type": "mention_only"}`, `{"type": "always_awake"}`, and `{"type": "thread"}`, although some values aren't available in every channel or organization. Elin posts this body to `/v1/organizations/claude_tag/slack_channels/$CHANNEL_ID`, using the channel's `slch_` ID:

```json
{"settings": {"reply_mode": {"type": "mention_only"}}}
```

If Ravi changes his mind, she can't undo it by sending `null`, because `reply_mode` can't be cleared. She sends this instead:

```json
{"settings": {"reply_mode": {"type": "automatic"}}}
```